**Can someone give me the big picture of what lives where in Claude Tag? And where do my DMs with Claude fit?**

Claude Tag, Claude in Slack, has three nested levels. A scope holds channels and is where identity and access are set. Each channel keeps its own memory, alongside workspace notes shared from public channels. Each thread inside a channel holds the work in progress, such as fixing checkout latency in `#platform-eng`.

One-to-one DMs with Claude sit outside every scope and run on your own account. They may not be available to you, because an Owner can turn off DMs for the whole organization.